A reader of an inconclusive investigation needs to know which theories are dead and how sure the investigator is. Anthropic's On-Call Kit records every discarded hypothesis beside the evidence that ended it, and states certainty as an approximate figure (~N%) with the remainder identified by name. The template's example puts ~70% on the sender's identity being rewritten in transit and assigns the other 30% to a silent drop between the proxy hops. In a `lessons.md` investigation entry, these two records are the fields "Rabbit holes eliminated" and "Confidence".